**Hard limits in the single-agent-loop-kit audit**

Anthropic's single-agent-loop-kit, in the audit step of its skill, treats some prompt rules as a special case: the ones that are really hard limits. The kit's position is that such rules "belong in a tool, where they can be enforced". Claude notes them while reading each agent's prompt, the router's included, and lists them under "Prompt notes" in the plan so that the fold step, which moves a subagent into the main agent as a skill, tools, or both, has them at hand.